# Code review: a serializer for replayed Claude API conversations

**Change under review.** A harness stores conversations in its own message types and rebuilds the request on every turn. It targets Claude Haiku 5.5, a model with preserved thinking: the API checks each replayed `thinking` block against the `system`, `tools` and earlier messages that produced it, and an edit costs the reasoning after that point or fails the request.

**Comment 1: string content becomes a single text block.** Acceptable. The conversation check treats the two forms as equal.

**Comment 2: keys are emitted alphabetically, and `cache_control` markers move each turn.** Acceptable for this check. Key order and `cache_control` markers are both ignored, as is any request parameter outside `system`, `tools` and `messages`.

**Comment 3: text blocks are trimmed and blank ones dropped.** Acceptable. Leading and trailing whitespace and whitespace-only text blocks do not count.

**Comment 4: runs of spaces inside stored text are collapsed on reload.** Blocking. Interior whitespace is compared, so text sent one way and replayed another is an edit.

**Comment 5: thinking blocks are filtered out one at a time by length.** Blocking. The surviving blocks must be an unbroken run of the original sequence. Trimming the oldest, the newest, or both is allowed, but taking one from the middle, or changing the order, fails the block after the gap.

**Verification requested.** Capture request bodies as they go over the wire and compare each consecutive pair with the Python script:

```text
python3 shared/preserved-thinking-migration/prefix_diff.py captures/conversation-0001.jsonl
```

The filter in comment 5 should surface as a `!` line reading `CHAIN-BREAK`, which the exit status counts as a real break. Summarized messages left unremoved trigger the same line.